**I figured the models covered by classifier refusals in Managed Agents would match the Messages API, Mythos included. Is that right?**

The lists differ. On the Claude API, classifier refusals (safety checks declining a request) are in beta for Managed Agents and apply to nine models: Claude Fable 5.2, Claude Fable 5.1, Claude Fable 5, Claude Opus 5.6, Claude Opus 5.5, Claude Opus 5, Claude Sonnet 5.6, Claude Sonnet 5.5, and Claude Haiku 5.5.

No Claude Mythos model is among them. Claude Mythos 5.2, Claude Mythos 5.1, and Claude Mythos 5 appear on the Messages API list only. For the nine Managed Agents models, refusals are always on, and a refusal ends the agent's turn and leaves the session idle.